**Q: Java here. Two things for Claude Managed Agents: enabling agent-written workflows, and naming which of my agents they may call. What are the names?**

Both live under the agent's `multiagent` block. Its `workflows` setting switches dynamic workflows (the beta feature that lets an agent write multi-agent programs and start runs) on or off. Inside `workflows` is a list of the predefined agents that a run can use, called `predefined_agents`. Java spells that list `predefinedAgents`, and so does PHP.

If your team also works in C# or Go, all three names are capitalized there: `Multiagent`, `Workflows`, and `PredefinedAgents`.